German push notifications from a plant-care app come out uneven. The entire instruction sent to Claude Opus 5.6 is "watering reminder, German," and the developer is searching for some separate tuning method for foreign-language text.

The place to start is the prompt. General prompting techniques from prompt engineering improve Claude's multilingual output quality, so the Prompt engineering overview is the guidance to apply to this German task. Several language-specific practices go alongside it: state the input and output languages explicitly, ask for "idiomatic speech as if it were a native speaker" to improve fluency, and consider cultural and regional context. A fuller prompt in the Python SDK:

```python
client = anthropic.Anthropic()

message = client.messages.create(
    model="claude-opus-5-6",
    max_tokens=1024,
    system="The input is in English. Write a one-sentence watering reminder in German for users in Austria. Use idiomatic speech as if you were a native speaker.",
    messages=[{"role": "user", "content": "Basil, last watered three days ago."}],
)

print(message.content)
```